Runs that stop for longer than 4 hours, and attestation activities that surface days after their `created_at`, both leave gaps that a short window cannot fill. A pipeline already pulling everything from `GET /v1/compliance/activities` in Anthropic's Compliance API therefore takes on two schedules. On each run it sets `created_at.gte` to 4 hours ago; once every day it sets `created_at.gte` to 15 days ago, deduplicating on `id` in both cases. These are the 4-hour re-read and the daily 15-day re-read for late Security posture activities.